Late in a heavy week, a graduate student analyzing survey data with Claude Code passes his Claude plan's usage limit and keeps working on usage credits. Suddenly every coffee break is followed by a sluggish first answer, which did not happen on Monday.

Claude Code changed how long it asks the API to keep his cached context. Within a subscription's included usage, the main conversation's prompt cache has a one-hour time to live (TTL). Once Claude Code draws on usage credits, that usage is billed, so it drops the main conversation to the five-minute TTL, which charges a lower rate for cache writes.

If he prefers the hour and accepts the higher write rate, he has to choose the TTL himself. On Claude Code v2.1.242 or later, he sets `promptCacheTtl` to `1h` or uses the environment variable:

```bash
export CLAUDE_CODE_PROMPT_CACHE_TTL=1h
```